**Q: I want usage for both Claude Desktop and Claude for Microsoft 365 in one call to the Claude for Government Analytics API. Do I pass a comma-separated list? I'm using curl.**

Repeat the parameter instead. In the Analytics API (beta), a query parameter that ends in `[]` takes several values when you give it once per value, as in `products[]=desktop&products[]=m365`. With curl, add `--globoff` so that curl doesn't interpret the `[]`:

```bash
curl --globoff \
  "https://<claude-for-government-host>/gateway-api/v1/organizations/analytics/usage?starting_at=2026-10-31T00:00:00Z&products[]=desktop&products[]=m365" \
  -H "x-api-key: <your-admin-api-key>" \
  -H "anthropic-beta: analytics-usage-cost-2026-08-24"
```

The other bracketed parameters, `group_by[]`, `models[]`, and `actor_ids[]`, take several values in the same way.